**Seeing `available` printed from Python**

A status of `available` tells you that a Google Cloud Storage bucket set up for Enterprise Frontier Safeguards (beta) customer-owned storage has passed all of Anthropic's checks. Console users trigger those checks with **Test setup**. From code, the same bodiless Admin API request goes out with the ID of Anthropic's record of the bucket, called an External Storage, and the result is read from `storage.status.type`:

```python
import anthropic

client = anthropic.Anthropic()
storage = client.beta.organization.external_storage.activate(
    "estrg_01SDCCSbTxrXDpWc1phhtcfK"
)
print(storage.status.type)
```

The Python SDK method doing the work here is `activate`.